**Saving an approved permission for the whole team from a prompt**

Whether a permission rule saved from a Claude Code prompt can land in the team's shared settings depends on where you run Claude Code. In the CLI it can't, since saved rules always go to your own local settings file. To pick a different destination, including the project's shared file where the rule affects everyone, answer the prompt in the VS Code extension. There, the permission approval card offers the choice of destination file.